Two squads at a logistics company share one internal library. One squad calls Claude directly to draft carrier emails, and the other runs a hosted agent that reroutes shipments. They want a single list of models whose declined requests matter to both.

Those declines are classifier refusals, produced when a safety check stops a request or response. On the Claude API, nine models are listed for them in both the Messages API (Available) and Managed Agents (Beta):

- Claude Fable 5.2, Fable 5.1 and Fable 5
- Claude Opus 5.6, Opus 5.5 and Opus 5
- Claude Sonnet 5.6 and Sonnet 5.5
- Claude Haiku 5.5

The list is shared, but detection differs. A Messages API refusal has `stop_reason` set to `refusal`. In Managed Agents, the turn ends, the session goes idle, and the idle event's `stop_reason` or `stop_details` has the type `refusal`.